**Our config file keeps limits as dollar floats, like `1.25`. Any conversion needed before they go into a Claude Managed Agents session budget?**

Two conversions are needed: dollars to cents, and number to string. In Claude Managed Agents (beta), the budget's `amount` is a whole number of US cents written as a string, so your `1.25` becomes `"125"`, and a $10 limit becomes `"1000"`. The API takes a string instead of a number so that floating-point rounding is never applied to the amount. The value sits inside `max_list_cost`, the ceiling on what the session can spend at public list rates, alongside the currency, which is currently `USD` only:

```python
budget = {
    "type": "limit",
    "max_list_cost": {"amount": "125", "currency": "USD"},
}
```